**If Terraform shows human review as "disabled" on my Anthropic workspace, that alone means it's off, correct?**

Not by itself. In the Anthropic Terraform provider's `anthropic_beta_workspace` data source, `inference_data_privacy.human_review` is the workspace's human review setting, and its `type` string is either "disabled" or "enabled". Anthropic's human review is off only while two conditions hold together: the setting is `disabled`, and Anthropic's approval stands. A `type` of "disabled" covers just the first. To read the setting, put `efs-2026-10-01` in `betas`, since Terraform skips `inference_data_privacy` otherwise; `human_review` also has a value only if the corresponding feature is enabled.